**How much should I budget for self-hosting Managed Agents workers on Claude Models on Google Cloud (Anthropic managed)? My estimate assumes we install the ready-made worker and paste in an environment key.**

That estimate describes self-hosted sandboxes on other platforms. On Claude Models on Google Cloud (Anthropic managed), you write the self-hosted worker yourself. The pre-built workers don't apply, and neither do the steps for environment keys. The CLI won't fill the gap, since `ant beta:worker` isn't supported on this platform.

Plan for development time, not an install step. The useful part of the self-hosted sandbox documentation is its description of what changes compared with `cloud`; skip its instructions for environment keys and pre-built workers. Managed Agents itself works here through the platform's SDK client, which is in beta.